`$.agent.call`, when a plugin makes one in Claude Code, is remembered by the sec-default mod from the `agent.call` event, in the same way sec-default remembers the model's own calls to keep a person's mod from running them early. Each maker's newest 256 are kept. A remembered call is matched against every person's mod except the plugin that made it. Its allow clears and excuses only that plugin's own calls, and a call made under a tool's alias stays remembered until the person's next prompt.